**Q: I assumed I'd grant Anthropic use of the bucket's KMS key through the key policy. Is that how EFS storage access works on AWS?**

No. For customer-owned storage in Enterprise Frontier Safeguards (EFS, in beta), the path into your bucket runs through IAM roles that you create in your own AWS account. Anthropic assumes them from its AWS account, `804820989669`, and then does its work in Amazon S3 and AWS KMS as those roles.

The key policy plays no part in naming who gets in: in the key that the setup file creates, the policy mentions neither Anthropic nor the roles. Administration of the key belongs to your account.